Once a device has been attested with Apple on first run, later requests draw on a cached, short-lived Keychain token, and an expired token doesn't trigger attestation again. Getting a fresh one takes a signature made locally in the Secure Enclave plus a single short round trip; if the app has been relaunched, it takes two. The credentials belong to that one device and are excluded from syncing and backups. This is how the `.appAttest` authentication mode behaves in Claude for Foundation Models, a Swift package in beta for iOS 27, macOS 27, visionOS 27 and watchOS 27.